**Can a self-hosted worker run inside a limited cloud sandbox?**

*To save on infrastructure, I'd like to start my self-hosted worker inside a Managed Agents cloud sandbox that has `limited` networking. Any catch?*

Yes, there is one. Running a self-hosted worker inside the sandbox is one of the cases affected by the Claude API restrictions on `limited` cloud sandboxes in Claude Managed Agents (beta). Those restrictions apply when `allowed_hosts` lets sandbox code reach `api.anthropic.com` and that code calls the Claude API, which then rejects some of the calls. The general remedy is to move affected calls out of the sandbox. A successful test doesn't settle the question either, because some of the errors reach sandboxes in stages.